**I'm new to this and just want something I can paste into a terminal to see a Claude Tag Bundle's allowed and blocked hosts. What would that be?**

This curl command calls List Bundle Domains, a beta organization endpoint of the Claude API:

```bash
curl https://api.anthropic.com/v1/organizations/claude_tag/bundles/$BUNDLE_ID/domains \
    -H 'anthropic-version: 2026-10-21' \
    -H 'anthropic-beta: experimental-claude-tag-2026-10-21' \
    -H "Authorization: Bearer $ANTHROPIC_API_KEY"
```

Set two shell variables before you run it. `BUNDLE_ID` holds the Bundle's identifier, which starts with `capp_`, and `ANTHROPIC_API_KEY` holds your API key. The key travels as a Bearer token in the `Authorization` header. That line uses double quotes so the shell expands the variable.